**Why the tutorial's Python MCP client misses later tool changes**

If a Model Context Protocol (MCP) server changes its tools after the connection is made, the Python chatbot from "Build an MCP client" keeps working from its original list. It asks for the tools a single time, while connecting, and stores every `tool` in `response.tools` in this shape:

```python
{"name": tool.name, "description": tool.description, "input_schema": tool.input_schema}
```

Those dicts go into `self.tools`. The one call that supplies them is `response = await self.client.list_tools()`, where `self.client` is the Python MCP SDK's `Client`.